**What are the handling rules for captured request bodies during a preserved-thinking migration?**

Treat a capture as the real conversation your end users had, because that is what it is. Redaction is not an option: the Claude API's preserved-thinking check, which validates each `thinking` block against the conversation before it on models such as Claude Fable 5.2, compares the bytes, so altering the text breaks the measurement.

Four rules follow:

- Store captures outside the repository, or have version control ignore them.
- Never commit them, and never commit an eval set derived from them.
- Run the diff and replay scripts on a machine that is allowed to hold that data.
- Delete the captures when the work is done.